**Which status codes deserve their own branch when my code writes Claude Tag settings?**

Three are worth distinguishing in the Claude Tag API, which is a beta for Claude Enterprise organizations only.

A `404` comes back when `environment_id` names an environment or self-hosted runner pool that your organization doesn't have. A `400` comes back when it names an environment that is archived. Both call for a different ID, and because a refused value stops the whole write, no setting from that request is stored.

A `409` conflict error has another cause: some other change was made while your request was running. It usually means that the API stored no setting, but "usually" is not a guarantee, so read the channel or workspace before assuming its state.